**Deprecation warning template**

The marketplace guide in plugin-dev's command-development skill recommends that a Claude Code slash command warn the user who passes a deprecated flag. The warning names the version that deprecated the flag, the version that will remove it, the replacement with old and new usage, and a migration guide. Execution then continues, and both flags are handled during the deprecation period. The example template reads:

```markdown
if [ "$1" = "--old-flag" ]; then
  ⚠️  DEPRECATION WARNING

  The --old-flag option is deprecated as of v2.0.0
  It will be removed in v3.0.0 (est. June 2025)

  Use instead: --new-flag

  Example:
    Old: /command --old-flag value
    New: /command --new-flag value

  See migration guide: /command migrate

  Continuing with deprecated behavior for now...
fi
```